Greenhouse growers upload soil readings to an app, and an agent writes watering schedules as text files. The developer needs to pull only the schedules back, without re-fetching the readings that went in.

In Claude Managed Agents (beta), files written to `/mnt/session/outputs/` in a cloud container are retrieved through the Files API after the turn completes:

```ts
for await (const f of client.beta.files.list({
  scope_id: session.id,
  betas: ["managed-agents-2026-04-01"],
})) {
  if (!f.downloadable) continue;
  console.log(f.filename, f.size_bytes);
  const resp = await client.beta.files.download(f.id);
  const text = await resp.text();
}
```

The `downloadable` check matters because the list also holds the mounted input files. Each entry exposes `filename` and `size_bytes`. This TypeScript needs `@anthropic-ai/sdk` 0.88.0 or later. Outputs can take about 1-3 seconds to appear after `session.status_idle`, so an empty list deserves a retry or two.